Priya maintains a small library and keeps pasting the same three paragraphs of release instructions into her workflow file, even though her team already saved those steps as a reusable command they run in Claude Code. She wonders whether the automation can call that command instead.

It can. The Claude Code GitHub Action, which runs Claude Code inside a repository's GitHub Actions workflows, has a `prompt` input that takes either plain text or a skill invocation. Plain text looks like `prompt: "Generate a summary of yesterday's commits"`. A skill stored in the repository's `.claude/skills/` directory is invoked as `/skill-name`, and a skill packaged in a plugin is invoked with the namespaced form `/plugin-name:skill-name`. Because the workflow supplies a `prompt`, the action runs in automation mode, so Claude starts without waiting for an `@claude` mention.